The `span.outcome_evaluation_*` events in a Claude Managed Agents session (beta, Claude API) refer to an `outcome_id`. The server generates that id, and the client reads it from the echoed event in the Send Events response (`POST /v1/sessions/{session_id}/events`). The input being echoed states an outcome the agent should pursue, and the agent starts working as soon as it is received. That input event is `user.define_outcome`.